A Linux user running native Wayland needs their desktop's GlobalShortcuts portal in order to call up Claude with a system-wide keyboard shortcut. On X11 the shortcut works, with no such requirement stated. The shortcut in question is the Quick Entry global hotkey in Anthropic's Claude Desktop for Linux beta.